A language school is adding an assistant to its student portal, where learners ask about grammar and follow up on the replies. The developer has tried writing grading criteria for every answer and finds it unworkable. In Claude Managed Agents, rubrics belong to an outcome, the way of starting a session in which the harness grades one deliverable and iterates against explicit criteria. This job has no single deliverable.

A conversational kickoff is the fit here. It suits interactive jobs, such as a chat surface or work that a human steers in the loop, and jobs that answer a stream of questions or requests. In those cases no outcome is set per answer. The portal assistant therefore starts conversationally, while a separate job such as producing one term report would be a candidate for an outcome.